**I've contributed to plenty of open source projects, but each has its own flow. What's the pull request process for anthropics/anthropic-sdk-rust?**

The contributing guide of the Anthropic SDK for Rust lays out six steps. First, fork the repository and cut your branch from `main`. Second, make the changes while keeping to the project's code style guidelines. Third, add tests or update existing ones as appropriate. The fourth step is conditional: update the documentation if your change touches public APIs or user-facing behavior. Fifth, run the test suite and confirm that every test passes. Last, open the pull request with a clear description that covers both what the change is and what motivated it.